Personal marketplaces, the plugin containers owned by individual members of a Claude Enterprise organization, are open to file downloads by any Plugins API key with `read:plugins`, `read:org_audit` or `read:compliance_org_data`. This includes files that claude.ai's admin settings do not show. A `read:org_audit` or `read:compliance_org_data` key bound to the parent organization goes further: by passing `organization_id`, it downloads such files from any organization under that parent that has access to the API. The Compliance API Activity Feed can record these downloads, but a record is not guaranteed.